**Q: I need to explain context compaction to my support manager, who doesn't code. Is there a simple analogy?**

Compare it to a human support agent's day, as the Claude Cookbook tutorial of November 24, 2025 does. The agent resolves a ticket, documents it briefly in the system, closes it and moves to the next one. Nobody keeps every knowledge base article and full response draft open while handling new tickets.

Automatic context compaction gives a Claude agent the same habit. With the `compaction_control` parameter in the Anthropic Python SDK (0.74.1 or later), the conversation history is cleared once token usage passes a threshold, and a short summary plays the role of the brief note. That is the SDK-based version; for Opus 4.6, server-side compaction is recommended.